**How to define an outcome for a Claude Managed Agents session**

Claude Managed Agents (beta, header `managed-agents-2026-04-01`) lets a client state a target for a session with a `user.define_outcome` event. The event has three working fields: `description`, `rubric` and `max_iterations`.

1. Write the goal in `description`.
2. Supply a `rubric`. This field is mandatory, and it comes in two forms. Inline text is written `{type: "text", content}`, and a file reference is written `{type: "file", file_id}`.
3. Set `max_iterations` if the default does not suit the job. Leaving it out gives 3, and the highest accepted value is 20.

A complete event that uses a file rubric and allows five iterations:

```json
{
  "type": "user.define_outcome",
  "description": "Build a DCF model for Costco in .xlsx",
  "rubric": { "type": "file", "file_id": "file_01..." },
  "max_iterations": 5
}
```

The text form swaps only the rubric object. This version also omits `max_iterations`, so the limit of 3 applies:

```json
{
  "type": "user.define_outcome",
  "description": "Build a DCF model for Costco in .xlsx",
  "rubric": { "type": "text", "content": "The workbook includes a sensitivity table." }
}
```

After sending, watch for the echo. The platform returns the event with two added fields, `outcome_id` and `processed_at`.

Should the request come back with HTTP 400 and the error type `invalid_request_error`, it was malformed or lacked a required parameter. Because `rubric` is required, confirm that it is present and matches one of its two shapes.